**`base_url` on Claude apps gateway upstreams**

`base_url`, set on an upstream in the Claude apps gateway, points that upstream at another endpoint. It became the way to do this for Bedrock, Vertex and Foundry upstreams in Claude Code 2.1.321, released November 9, 2026. In that version, those three kinds of upstream began ignoring the `ANTHROPIC_*_BASE_URL` variables in the gateway's environment.